# Code review: mixing clocks in an MCP App widget election

**Context.** This TypeScript widget, built on `@modelcontextprotocol/ext-apps` for Claude, elects the newest copy of itself over a `BroadcastChannel`. Its ordering value, `orderKey`, normally comes from the server's `createdAt` in the tool result. The change under review falls back to `Date.now()` when the `toolresult` event is late, yet the comparison is untouched:

```ts
function isYounger(other: { orderKey: number; seq?: number; instanceId: string }) {
  if (other.orderKey !== orderKey) return other.orderKey > orderKey!;
  if (other.seq != null && seq != null && other.seq !== seq) return other.seq > seq;
  return String(other.instanceId) > String(instanceId);
}
```

**Blocking: two clocks are being compared.** A `createdAt` from a tool call made hours ago is always smaller than a client timestamp taken just now. Whichever instance happened to fall back would therefore be marked live, wrongly. Tag every key with where it came from, and decline the comparison when the origins differ:

```ts
type KeySource = "server" | "client";
let keySource: KeySource = "client";

function isYounger(other: { orderKey: number; seq?: number; instanceId: string; keySource: KeySource }) {
  if ((other.keySource === "server") !== (keySource === "server")) return false;
  if (other.orderKey !== orderKey) return other.orderKey > orderKey!;
  if (other.seq != null && seq != null && other.seq !== seq) return other.seq > seq;
  return String(other.instanceId) > String(instanceId);
}
```

The guard comes first. After it, the order stays as before: `orderKey`, then `seq`, then the instance ID.

**Blocking: siblings cannot see the tag.** The guard reads `other.keySource`, so the field has to travel with each message. Add `keySource` in three places:

- the messages posted by `announce()`,
- the `born` reply sent in answer to a sibling's `hello`,
- the value type of the `peers` Map that stores what siblings have broadcast.

```ts
channel.postMessage({ type: "born", instanceId, orderKey, seq, keySource });
```